A hobbyist plugin author wants his Claude Code plugin to point the session at a different place for sign-in details. On his employer's laptop the write is refused, although the company's managed settings never mention that variable.

The refusal comes from sec-default, the security mod built into Claude Code for organizations. On every build, whatever managed settings hold, it refuses a person's plugin that uses `$.env.set` to set or unset any of nine variables that move where policy and sign-in are read from. A write of one would point a later load or launch at another policy, so these names need no entry in managed `env` to be protected. A related pin is conditional: where policy names a launcher, sec-default also refuses a person's plugin a write or unset of the launcher's variable.